Before letting automated translators loose on his team's code, a staff engineer wants starting documents for the translation rules and a way to block expensive operations. He also wants to know the reasoning behind each restriction.

The `templates/` directory of Anthropic's Claude Code Migration Kit covers this. It contains `RULEBOOK.md`, `inventory.tsv` and `settings.json`, along with an explanation of why each rule exists.

In a structure-preserving migration, the rulebook acts as a lookup table for how each construct translates. The settings file bans expensive operations by configuration rather than by request. He copies `templates/settings.json` to the target repo's `.claude/settings.json` himself before prompt 03, following `templates/settings.README.md`. Prompts 03 and 04 verify that the file exists and stop without it. The kit's README reports that in one early test run this step was silently skipped and nothing caught it.